**Q: We upgraded to Claude Code 2.1.257 and our team goes through a Claude apps gateway. Fable 5.1 is the new default Fable model, so asking for `fable` gets us 5.1 now, right?**

Not in gateway sessions. Claude Code 2.1.257 did make Claude Fable 5.1 the default Fable model, but the same release changed the `fable` and `best` aliases in Claude apps gateway sessions to keep resolving to Fable 5 for the time being. The reason given was that gateways not yet configured for Fable 5.1 reject it. To use Fable 5.1 in such a session on that release, you open `/model` and pick Fable 5.1 yourself.